**Reissue and plant patents need different handling**

Reissued patents bring their own defenses, namely intervening rights under §252, the recapture rule and the original-patent requirement, though they are otherwise handled like the utility patent they reissued. Patents on asexually reproduced plant varieties fall under a separate regime, 35 U.S.C. §161. The number reveals which kind is asserted: `RE` for reissue, `PP` for plant and `D` for design. Reading that prefix is Claude's first step in the patent mode of `/ip-legal:infringement-triage` from Anthropic's claude-for-legal repository, which leaves plant patents unanalyzed and sends them to plant-patent counsel.